**Why one task can use far more tokens than a conversation**

A single debugging session or agentic task can consume many more tokens than ordinary back-and-forth conversation, often without the user noticing. In coding sessions, the extra tokens come from system prompts, file context, tool calls, and reasoning over many turns, which makes Claude Code a higher-intensity surface on Claude Enterprise. Intermediate usage from Skills, agentic workflows, and multi-step execution, possibly invisible to the user, does the same for Claude Cowork. Core chat stays lower, growing with message length and history. Enterprise admins are advised to explain the difference in onboarding material.